**My setup script runs `claude plugin install`, and the manifest error names some odd directory I've never heard of. How do I tell which plugin broke, and can the script detect the failure?**

When a plugin's manifest, `.claude-plugin/plugin.json`, is corrupt or invalid, Claude Code's `claude plugin install` reports it with this prefix and exits with code 1, which your script can check:

```text
Failed to install plugin "<name>@<marketplace>":
```

Read the plugin's real name from that prefix. In the shell, the `<name>` in the line `Plugin <name> has a corrupt manifest file` or `has an invalid manifest file` can be a temporary directory name, which explains the unfamiliar name you saw.